**What physically is an Agent Skill on Claude Platform, and is there an API for them? Asking before I plan our repo layout.**

An Agent Skill is a folder, and it uses the `SKILL.md` format. For your layout, that means following the skill folder structure and writing the `SKILL.md` content in the expected format. Skills also have a defined loading behavior that is worth knowing while you plan.

There is an API too. The Skills API lives at `/v1/skills`.

One check for existing code: search it for `skills-2025-10-02`. Integrations on `skills-2025-10-02` have migration steps to follow, so include that work in your plan if the string appears.